After a week of using a monitoring service, a site reliability engineer called Dmitri remembers that one endpoint felt fast. He wants to put a response-time figure in the guide he is writing for an AI agent, along with a long table of every parameter.

The contributing guidelines for claude-tag-plugins, Anthropic's repository of plugins that connect @claude to SaaS services, address both ideas. A plugin's `SKILL.md`, its connection guide and description of core operations, must not include specific performance numbers or benchmark claims without a citation. Dmitri either cites a source for his figure or removes it.

The guidelines also say to keep the prose qualitative and let the API reference docs carry the detail. His parameter table belongs with the reference docs in the plugin's `references/` folder, which holds the full endpoint catalogs.